**MCP operations that support pagination**

Four Model Context Protocol (MCP) operations support pagination, meaning that a server can return their results in smaller chunks linked by cursors. In the 2026-07-28 specification they are:

- `resources/list`, which lists available resources
- `resources/templates/list`, which lists resource templates
- `prompts/list`, which lists available prompts
- `tools/list`, which lists available tools